**Two voices from Ramp: Rahul Sengottuvelu and Austin Ray compared**

Ramp CTO Rahul Sengottuvelu and Staff Software Engineer Austin Ray both answered Boris Cherny of Anthropic in an Office Hours conversation. On three topics, Sengottuvelu described a practice and Ray added an angle of his own.

| Topic | Sengottuvelu | Ray |
|---|---|---|
| Which model to build for | The next one or the one after, since Ramp removed scaffolding over and over once the model outgrew the harness built around it | A "velocity bet": what makes agents work really well now becomes technical debt quickly |
| Agent access | Agreed with Cherny's description of a read-only service key for systems like BigQuery or Datadog | Traditional hard controls on top, on the principle of least privilege |
| Checking code as models improve | Verification loops being readied, especially CI and CD | Reviewers' targets change over time |

On the first topic, Sengottuvelu spoke from experience: Ramp learned to step back and wait out a shortcoming. He conceded that the team is not perfect at this and must still make the product work today to have a business. Ray framed the same choice in terms of resources, saying that technical debt slows a team down and that aiming a little further into the future, or sometimes a lot further, gets it further with what it has.

For access, Ray's addition concerned what an agent is able to attempt at all. Least privilege, in his words, covers "the basics of not even giving it the opportunity to do certain things."

His point about review followed from model progress. As models get smarter, he said, they stop making certain classes of mistakes, and spending reviewer tokens on those classes is no longer worth it.